Priya is building a task board that appears inside a Claude conversation. Her first draft sends a chat message every time someone sorts the list or ticks off a task, so the conversation fills with clutter.

She is building an MCP App, an interactive interface that appears within Claude's conversational flow, and its design guidelines assign these actions to the app's own UI:

- Direct manipulation, such as sliders, toggles, and selections
- Filtering or sorting data that the app is already displaying
- Expanding and collapsing content sections
- Confirming or executing a prepared action, such as "Mark complete," "Send," or "Save"
- Interacting with visualizations, such as hover states or clicking data points

Each of these is a direct UI action on content the app already controls. Priya should sort the tasks, collapse the groups, and handle the "Mark complete" button inside the app, and leave chat for requests that need Claude to understand language.